**Q: When payroll-prep, from Anthropic's Small Business plugin, says somebody took more paid time off than they had, it's working that out from our accrual policy, isn't it?**

It isn't. The skill flags PTO (paid time off) taken beyond the available balance, but its anomaly rules say the balance is never an estimate from accrual rules. The number has to be the payroll system's own figure. For Gusto, that figure comes from `get_time_off_balances`. For QuickBooks Payroll, it comes from the policy balances. As with every check in the skill, going over the balance produces a flag for the owner to answer, and the skill does not fix the entry itself.